Nine operations make events the largest of seven tags, or endpoint groups, in Zoom's Calendar API. The acl and calendar list tags follow with five each, calendars has four, settings has three, and colors and freebusy have one apiece. Together they total 28 endpoint operations on 16 path templates. These counts are given by `references/calendar.md`, the Calendar inventory in the partner-built Zoom plugin in anthropics/knowledge-work-plugins.